# How to move from `chatTabEnabled` to `desktopHome` in Claude Desktop on 3P

In Claude Desktop on 3P (third-party deployments), the boolean `chatTabEnabled` ("Allow Chat", since 1.13576.0) enables Chat for quick questions and drafting. It is deprecated and accepted until December 17, 2026. Its replacement is the enum `desktopHome` ("Desktop home", since 1.52386.0), which controls Unified Claude, a single view of chats and tasks that replaces Allow Chat, Advanced file analysis and Allow tasks.

**1. Choose a value.** Use `standard` to turn Unified Claude on. Use `off` to leave only Code, or nothing where Code is off. Whether Code is available is still decided by `isClaudeCodeForDesktopEnabled`.

**2. Write it in lowercase.** An unset key is read as `standard`, while a non-empty value that the app does not recognize, such as `Standard`, is read as `off`.

```json
{ "desktopHome": "standard" }
```

**3. Set `off` explicitly for Code-only users.** After the deadline, releases that follow 4.4212 and its hot fixes ignore `chatTabEnabled`, and earlier releases go on reading it. On the releases that ignore it, people who had only Code get the Claude tab too unless `desktopHome` is `off`.

**4. Check profiles that contain only old keys.** On those same releases, a device profile holding nothing but settings past their deprecation date has no effect, as if it were not installed.

**5. Review retention.** If you choose `standard` and use `chatSessionRetentionDays`, set the task retention period as well, because it covers new conversations that are tasks.